Last week a drone-survey agent wrote a map provider's key into its long-term notes and then overwrote the note. The key survives in the note's history. The developer wants the text gone but still needs the record of when the note changed and who changed it.

Redact fits this case. In Claude Managed Agents memory stores (beta), every change to a memory creates a memory version. Redacting a version scrubs its content and preserves the audit trail of who did what and when. The operation is built for compliance workflows such as removing leaked secrets, removing PII, or fulfilling user deletion requests. Deleting the memory alone would not help, since its versions remain.

```python
client.beta.memory_stores.memory_versions.redact(
    version_id,
    memory_store_id=store.id,
)
```

This Python call can't target the current head version of a live memory. Had the key been in the latest version, the developer would write a new version or delete the memory first.